Vibe Prospecting is a plugin listed in the Claude marketplace. It brings B2B (business-to-business) data into a Claude chat, where a user can put that data to work creating lead lists, researching companies and personalizing outreach. Its listing sums this up in one line: "Power your chat with B2B data to create lead lists, research companies, personalize your outreach, and more." The marketplace page offers an "Add to Claude" link.